**Q: My Claude Code subagent gets zero tools from an MCP server called `reports__v2`. I put `mcp__reports__v2` in `tools`. What's wrong?**

The entry is missing its ending. For an MCP (Model Context Protocol) server whose name contains a double underscore, the `tools` field of the subagent's frontmatter needs three parts: the prefix `mcp__`, the server's whole name, and a trailing `__*`. Your version, `mcp__reports__v2`, matches none of that server's tools, which is why the subagent sees nothing. Write it like this:

```yaml
---
name: report-reader
description: Reads data from the reports__v2 server
tools: mcp__reports__v2__*
---
```

With `mcp__reports__v2__*` in place, the subagent receives every tool that the `reports__v2` server offers.